Plotting several series on one Chart.js line chart calls for a color per series. In Anthropic's `/build-dashboard` skill (data plugin, knowledge-work-plugins repository), the dataset index `i` wraps around the `COLORS` array for the border, and `'20'` is added to that color for the background. Every series gets `borderWidth: 2`, `tension: 0.3`, `pointRadius: 3`, `pointHoverRadius: 6` and `fill: ds.fill || false`. The function that maps datasets this way is `createLineChart`.

```javascript
function createLineChart(canvasId, labels, datasets) {
    const ctx = document.getElementById(canvasId).getContext('2d');
    return new Chart(ctx, {
        type: 'line',
```